Priya's pull request to Anthropic's C# SDK (anthropics/anthropic-sdk-csharp) was rejected by the automated checks over something her editor showed only as a mild suggestion. She is tempted to silence it.

The repository's CLAUDE.md explains the strictness. Lint consists of `dotnet csharpier check .`, using a pinned version obtained via `dotnet tool restore`, plus `dotnet format style` and `dotnet format analyzers` at info severity. Because the threshold is info, even IDE/CA suggestions fail it. CI, not a local run, is the source of truth, so the CI result is the one that counts if her machine disagrees.

The guide prefers fixing a finding over suppressing it. If Priya's case is one where a suppression is genuinely needed, she should add a comment to it.